**Q: Fetching one agent memory: is it "retrieve" in every language? Writing a cheat sheet for our polyglot team.**

Go is the outlier and calls it `Get`. For Claude Managed Agents memory stores (beta), the method that fetches one memory is spelled as follows:

- Go: `client.Beta.MemoryStores.Memories.Get()`
- C#: `client.Beta.MemoryStores.Memories.Retrieve()`
- TypeScript: `client.beta.memoryStores.memories.retrieve()`
- Java: `client.beta().memoryStores().memories().retrieve()`
- PHP: `$client->beta->memoryStores->memories->retrieve()`
- Command line: `ant beta:memory-stores:memories retrieve`

Go and C# look alike up to the last segment, so mark that difference on the sheet. All of these correspond to `GET /v1/memory_stores/{memory_store_id}/memories/{memory_id}`, which always returns the latest version of the live memory with its full content.